**Skipping the download-and-encode step for hosted images**

*Right now my script fetches each product photo from its link, encodes it, then ships it to Claude. Feels wasteful. Can I hand over the link instead?*

Yes, on the Claude API you can use a URL source, which references an image hosted online. Put an `image` block with `"type": "url"` in the user message's content list, then a text block with your question. In the Anthropic Python SDK:

```python
import anthropic

client = anthropic.Anthropic()
message = client.messages.create(
    model="claude-opus-5-6",
    max_tokens=1024,
    messages=[{
        "role": "user",
        "content": [
            {
                "type": "image",
                "source": {
                    "type": "url",
                    "url": "https://platform.claude.com/docs/images/vision-example.jpg",
                },
            },
            {"type": "text", "text": "What product is shown here?"},
        ],
    }],
)
print(message)
```

Keep your fetch-and-encode path if you deploy on Amazon Bedrock or Claude Models on Google Cloud (Google managed). URL sources are not available on those platforms, which take base64 only.